A property manager has lease documents on his laptop, a maintenance tracker open in his browser, and a few other tools he touches daily. His routine with Claude is to copy a paragraph out of one place, paste it into a conversation, copy the answer back, and repeat until the afternoon is gone.

Claude Cowork removes that shuttle work. It is an agentic way of working with Claude, meaning that Claude carries out the steps of a job itself instead of only replying. Compared with Claude Chat, which is available on the web, desktop and mobile, Cowork can run on his computer and complete work across his files, browser and tools. He describes the outcome he wants and reviews what comes back. Browser work requires Claude in Chrome to be connected, and operating native desktop applications requires computer use to be enabled.